**If a Claude Cowork plugin needs something like Salesforce or Slack, do I have to go track down those integrations separately?**

You don't. A Claude Cowork plugin can bundle connectors, which are the MCP integrations the plugin depends on, so they come in the same package and you avoid hunting for them. Anthropic's Claude Cowork product guide names Salesforce, Asana, Slack, and internal tools as examples of what these connectors can reach. Connectors are one of three things a plugin may contain; the other two are skills (step-by-step playbooks) and subagents (purpose-built assistants).